**Q: So Claude writes the changelog for the Python Agent SDK. I'd guess that happens in the release job, before the package goes up to PyPI?**

It happens elsewhere, and later. In the anthropics/claude-agent-sdk-python repository, Claude writes the changelog in `generate-changelog.yml`, a job that runs after the upload to PyPI. That job has none of the publishing credentials, which are the PyPI upload rights and the deploy key.

The `release` job in `build-and-publish.yml` holds publishing credentials and does not call Claude. It takes only `CHANGELOG.md` from the changelog job. Both jobs refuse that file unless it is a plain text file with no credential-like strings in it, and the repository's CLAUDE.md says to keep it that way.